"It found a merger agreement, but not the one I asked about." A developer hears this from attorneys testing her due diligence tool, which searches very long deal documents and passes the results to Claude. She followed the common pattern for searching a collection with an LLM, known as retrieval-augmented generation or RAG, in its basic form.

Basic RAG can fall short in two kinds of scenario: when the documents are large, and when precise information retrieval is crucial. Her tool meets both conditions, so the approach to consider is summary indexed documents, an advanced RAG variant. Claude first condenses every agreement into a concise summary. Claude then ranks how relevant each summary is to the attorney's query. This ranking is more efficient and needs less context than traditional RAG. Example code is in the Claude Cookbook's summarization recipe.